The API keys page of the parent organization console (admin.claude.com) shows parent-level keys, listing each key's scopes, organization, creator, and creation date. It is part of Claude centralized management, in beta on Enterprise plans. These keys belong to the parent organization, so they stay active after the person who created them is removed from it. Keys scoped to a single child organization don't appear on the page and remain in that organization's admin settings.